A developer building a sports trivia app wants to log what Claude looked up for each answer and how many lookups it made. On the Claude Messages API, the web search tool records both in its response.

When Claude searches directly, the `content` array typically runs in this order: a `text` block with the decision to search, a `server_tool_use` block holding the query, a `web_search_tool_result` block linked to it by `tool_use_id`, and `text` blocks with `citations`. The `server_tool_use` block has `name: "web_search"` and an `id` beginning with `srvtoolu_`:

```json
{
  "type": "server_tool_use",
  "id": "srvtoolu_01WYG3ziw53XMcoyKL4XcZmE",
  "name": "web_search",
  "input": {"query": "claude shannon birth date"}
}
```

The logger reads `input.query` for the search text, finds the result block whose `tool_use_id` equals that `id`, and takes the search count from `usage.server_tool_use.web_search_requests`.